At the end of every month, a finance systems analyst at a logistics company closes out the billing records through a dozen manual steps that exist only in her memory. She is going on leave and wants those steps written down so a colleague can repeat them. Anthropic's Operations plugin has a skill for this job. The runbook skill, stored at operations/skills/runbook/SKILL.md in the GitHub repository anthropics/knowledge-work-plugins, creates or updates an operational runbook, which is a step-by-step procedure for a recurring task. The Operations plugin is primarily designed for Cowork, Anthropic's agentic desktop application, and it also works in Claude Code. She can install it with two commands:

```bash
claude plugin marketplace add anthropics/knowledge-work-plugins
claude plugin install operations@knowledge-work-plugins
```

Because the skill covers updates as well as new documents, she can return to it when the monthly close changes.